A general-purpose assistant counts as a promptable offering on Claude Platform, where products built on Claude are classified as promptable or non-promptable by what their end customers can do. End customers of such an assistant can ask anything, and they receive Claude's answers as written. The classification also covers an assistant built for one profession, as long as its users can still ask anything and see those answers.